Address rules for an Inference hooks endpoint, the URL where Anthropic reaches a Claude Enterprise organization's AI security server for verdicts, center on IPv4. The host must be publicly routable and must have an IPv4 address. Anthropic uses that address even if IPv6 addresses exist alongside it. A URL is refused when its host is `localhost` or an IPv6 address. Private, loopback, and carrier-grade NAT ranges are refused at connect time.